**`limit` and `offset` on `list_sessions()`**

`list_sessions()` in the Claude Agent SDK for Python (v0.1.51 or later) returns metadata for a project's stored sessions, newest first. It takes two paging arguments, `limit` and `offset`, for projects with long histories. With pages of 20 sessions, the second page is requested like this, where `DEMO_DIR` is the project directory:

```python
from claude_agent_sdk import list_sessions

DEMO_DIR = "/path/to/project"
page_2 = list_sessions(directory=DEMO_DIR, limit=20, offset=20)
```

Session pickers typically request the first page up front and ask for further pages as the user scrolls.